**What does `stop_reason: "server_timeout"` mean on a Claude API response? The HTTP status was 200, so I'm confused.**

The request reached the server's time limit while Resumable Messages were enabled. Resumable Messages are a beta feature of the Claude API that you can turn on for requests that might run up against that limit.

They change how the limit is reported. A request that reaches it ends in a 200 response carrying `stop_reason: "server_timeout"` instead of failing with a `timeout_error`. With the feature on, a 200 status alone doesn't tell you that the request stayed within the time limit, so inspect `stop_reason` too.

Two cautions apply: the feature is in beta and must be enabled, and the server timeout behavior has some exceptions.